**SEP-1686 (Tasks): monitoring for suspicious patterns**

SEP-1686, created 2025-10-20, introduced tasks to the Model Context Protocol (MCP): call-now, fetch-later requests identified by a task ID. Among its audit and logging recommendations, it says that receivers, the parties that handle task-augmented requests, SHOULD monitor for suspicious patterns. It gives two examples of such patterns: many failed task lookups and excessive polling. The proposal documents the experimental tasks feature that shipped in the `2025-11-25` specification and is now a historical record, so the current specification is the place for binding requirements.